**Decision guide: matching an advisor's need to a Flourish tool**

An advisor who has connected Flourish to Claude through the Flourish MCP Server has nine tools available. The Flourish Financial listing in the Claude marketplace gives the tool names, and the guide below relies on what those names indicate.

*Looking for a particular user?* Three search tools exist, and the choice depends on which identifier is at hand.

- With an email address, the match is `flourish_search_users_by_email`.
- With an ID, it is `flourish_search_users_by_id`.
- With a name, it is `flourish_search_users_by_name`.

*Working with invitations?* Two tools cover this area. `flourish_invite_user` is named for inviting a user, and `flourish_get_pending_invitations` is named for retrieving the invitations that are still pending.

*Something else?* The four remaining tools are `flourish_get_user`, `flourish_list_users`, `flourish_get_rates` and `flourish_get_me`.

The listing describes the work that these tools are meant to assist: by its account, connecting Flourish with Claude can speed up routine analysis, make client meeting prep more streamlined and support tasks that recur. An advisor preparing for a meeting who knows only the client's name, for example, would find `flourish_search_users_by_name` the search tool that fits.

As for safeguards, the listing states that access is permission-based. It says this protects client information while still giving firms AI-driven discovery.